**Plain-language requests in Claude for Small Business**

Claude for Small Business, a plugin of pre-built workflows in the Claude marketplace, does not require a command for every job. It also takes growth requests phrased in ordinary language. An owner can ask Claude to "turn this into a proposal," "plan next week's content," or "win back customers who stopped buying," and Claude does the work described.